**The evidence only shows fragments. I can't tell what led up to the bad step.**

*Admin on a self-hosted Claude Managed Agents deployment here. I assumed a risk detection finding limits me to the bits it quotes. True?*

No, the excerpts also lead to the complete session. In the expanded finding, the **From the transcript** part holds the evidence. Open one of the excerpts and click **Open session**, and you can read the whole session instead of the selected pieces. That lets you see what came before and after the flagged act, and compare it with the description under **What Claude found** before you act on the recommendation under **What to do**.